**I'd like the learning app Claude is building to follow my own course. The chapter is long, though. Should I boil it down to bullet points before sharing it?**

Paste the whole thing. Claude's context window, the material it can work with in a conversation, handles substantial amounts of text, so a full textbook chapter, a set of lecture notes or a syllabus is a reasonable thing to share. A complete source also gives better results than a summary: Claude extracts structure and decides what to prioritize more effectively from the original than from your condensed version. Adding your own material this way makes the app cover what your course covers.